**Reviewing a teammate's upgrade PR. They deleted either the key or the token from every Claude client we construct, in C#, Go and Java. Overzealous cleanup?**

It's a required change. Under Claude API version `2026-10-21`, an API key and an authentication token share a header, so an SDK client holds one credential. The previous major versions (C# SDK v12, Go SDK v1 and Java SDK v2) worked differently: a client configured with both a key and a token sent both, each in its own header. In C# v13, Go v2 and Java v3, passing both in code is an error. When you review the PR, check that each client kept the credential it's supposed to authenticate with.